The ib-check-deck skill, titled "IB Deck Checker", is a quality checker for investment banking (IB) presentations. It belongs to the Pitch Agent plugin in Anthropic's GitHub repository anthropics/financial-services. Given a pitch deck or another client-ready presentation, the skill has Claude read every slide and then report findings across four dimensions: number consistency across slides, data-narrative alignment, language polish against IB standards, and visual and formatting quality control (QC).